`ClaudeModel` is the type that identifies a Claude model in Claude for Foundation Models, the beta Swift package that exposes Claude through Apple's Foundation Models framework. Besides the model ID, each value declares five kinds of capability: sampling parameters, effort levels, adaptive thinking, structured output, and image input. The package reads these declarations to decide which fields go into a request, since a model treats a field it rejects as a hard error. Constants compiled into the package, such as `.opus5_5`, come with the correct capabilities already set.